The founder of a small research boutique asks what level of quality Claude is told to aim for when it writes a first report on a stock.

The Task 5 (Report Assembly) reference of the initiating-coverage skill, in the equity-research plugin of Anthropic's anthropics/financial-services repository, describes the report as the culmination of Tasks 1-4 and sets four targets. It should be comprehensive (30-50 pages covering all aspects), professional (indistinguishable from major investment bank research), actionable (enabling an informed investment decision) and publication-ready. The stated benchmark is JPMorgan, Goldman Sachs and Morgan Stanley institutional equity research, and a client should come away understanding the company, its valuation and its risks.

These are targets that the skill sets. The repository's README adds that its agents draft analyst work product for review by a qualified professional and that nothing in the repository constitutes investment advice.